**Thinking controls in the Messages API and in Managed Agents, compared**

Thinking gives Claude room to work through a problem before answering. Both the Claude Messages API and Claude Managed Agents support it, but they expose different controls.

| Question | Messages API | Managed Agents |
|---|---|---|
| Is there a `thinking` field? | Yes, in the request | No, the agent has none |
| Can thinking be switched off? | On a few models only | No, it is always on |
| How is it tuned? | Effort | Effort, set on the agent's model |
| How is it reported? | Thinking blocks in the response | An `agent.thinking` session event, with no text |

Effort is the control that the two products share. It changes how readily Claude starts thinking and how deep that thinking goes. Shallow answers call for more effort. Routine requests that cost too much or take too long call for less. Steering thinking from the prompt handles a single turn that is harder or more routine than the rest.

A developer who brings Messages API habits to Managed Agents should not look for a place to put `{"type": "adaptive"}`, because Managed Agents sets the thinking configuration itself. An event handler should not try to read reasoning out of `agent.thinking` either, since that event reports thinking without any text.

Two special cases are worth knowing. Extended thinking, the form that uses a fixed token budget, is deprecated and belongs to earlier Claude models. Turning thinking off with `thinking: {"type": "disabled"}` works in the Messages API only on models that accept that value, and trying lower effort first is the better move.